A demand generation manager has the contacts on three new deals and wants to know whether an automated send reached any of them before the deal opened. Path B, the spot check for up to 10 named opportunities in the partner-built Common Room plugin's roi-attribution skill, uses `list_action_logs`, the per-contact workflow history.

Claude tests one contact first. If the reply is "Contact actions are not enabled", this step ends there. Otherwise it passes `contactId` and sets `since` to the created date minus the agreed lookback, following `nextCursor` until `hasMore` is false. The sourced candidate is the earliest `succeeded` log before creation whose action matches `sourced_actions`, the actions agreed with the user as able to source a deal. Other workflow steps are ignored. The logs cover workflow sends and segment changes but not research, and the check takes about 2 calls per contact.